"Ninety percent off everything" is what the treasurer of a community theater wrote in next season's budget. The theater's rehearsal helper sends the full script to Claude along with each actor's question, and its developer had mentioned that resending the script would become much cheaper.

The budget line overstates what Claude API prompt caching does. In the TypeScript SDK, the developer enabled it like this:

```typescript
const response = await client.messages.create({
  model: "claude-opus-5-6",
  max_tokens: 16000,
  cache_control: { type: "ephemeral" },
  system: scriptText,
  messages: [{ role: "user", content: actorQuestion }],
});
```

On repeat requests the discount covers only the cached portion of the request, not whatever falls outside it. Roughly 90% is a rough guide for that portion. Cache read prices differ by model, so no single figure holds for all of them, and the budget should use the price for the model being called. The first request is also billed at full cost.